Most third-party APIs look for their key in a request header, so a stored secret usually has no reason to appear in a payload. Payloads are also where more exposure lies: an agent often composes them out of the material it is working on. For a vault credential of type `environment_variable` in Claude Managed Agents (beta), these two points favor the narrower choice of filling headers alone. It is expressed by enabling just `header` within `injection_location`, the object that selects which request parts get the secret.